Lars manages a meditation studio's online sessions and wants a Linux server to play recorded guidance into Zoom as though it were someone speaking, with no physical microphone involved.

The Zoom Video SDK handles this with a virtual microphone, a class implementing `IZoomVideoSDKVirtualAudioMic`. The Zoom plugin's Video SDK Linux guide in Anthropic's knowledge-work-plugins repository gives its shape:

```cpp
class VirtualMic : public IZoomVideoSDKVirtualAudioMic {
public:
    virtual void onMicInitialize(IZoomVideoSDKAudioSender* sender) override { audio_sender_ = sender; }
    virtual void onMicStartSend() override { /* Start sending audio frames */ }
    virtual void onMicStopSend() override { /* Stop sending */ }
    virtual void onMicUninitialized() override { audio_sender_ = nullptr; }
private:
    IZoomVideoSDKAudioSender* audio_sender_ = nullptr;
};
```

The sender arrives once in `onMicInitialize` and is stored for sending later. Sending starts and stops in the next two callbacks, and `onMicUninitialized` clears the pointer. Lars assigns the mic to `session_context.virtualAudioMic` before joining.